**Kerberos, certificates and `ssh_config` for SSH sessions in Code**

Organizations that rely on their OpenSSH client's Kerberos, certificate or `ssh_config` support can have Claude Desktop on 3P connect through that client for SSH sessions in Code. The minimum version is OpenSSH 7.6, and Windows normally requires Win32-OpenSSH 9.4 or newer. One fallback remains: a Windows device with no usable client and no path given in `sshClientPath` uses the app's built-in SSH library. To select the OpenSSH client, set the key `sshTransport` to `system-openssh`.